Priya has just taken over platform administration at a logistics company. Build bots, deployment scripts and scheduled jobs all act under non-human identities, and her predecessor tracked them in a spreadsheet that nobody trusts. She wants the real list, straight from Anthropic.

The Claude API has an endpoint for this, List Service Accounts: `GET /v1/organizations/service_accounts`. It returns the service accounts that belong to the caller's organization, so Priya can replace the spreadsheet with a live query.

```bash
curl https://api.anthropic.com/v1/organizations/service_accounts \
    -H 'anthropic-version: 2026-10-21' \
    -H "Authorization: Bearer $ANTHROPIC_API_KEY"
```

The Bearer value has to be an OAuth access token carrying the `org:admin` scope, because Admin API keys are not accepted on this endpoint. By default the response holds 20 results per page and leaves out archived accounts.